**The 15 tools of the Savri Claude Connector, compared by group**

The Savri Claude Connector gives Claude 15 tools for working with Savri, a web analytics platform. With them Claude reads traffic data (visitors, pageviews, top pages, referrers, countries, goals and funnels) and creates or deletes conversion goals and funnels from within a chat. The tools fall into four groups.

| Group | Tools | Count |
|---|---|---|
| Sites and traffic | `savri_list_sites`, `savri_get_stats`, `savri_get_pages`, `savri_get_referrers`, `savri_get_countries` | 5 |
| Properties | `savri_list_properties`, `savri_create_property`, `savri_delete_property` | 3 |
| Conversion goals | `savri_list_goals`, `savri_create_goal`, `savri_delete_goal` | 3 |
| Funnels | `savri_list_funnels`, `savri_create_funnel`, `savri_delete_funnel`, `savri_get_funnel_stats` | 4 |

The names follow one pattern: the prefix `savri_`, then a verb, then an object. Four verbs appear across the set, namely list, get, create and delete.

Sites and traffic make up the largest group, and it is the only one without a create or delete tool. It has one list tool for sites and four get tools, for stats, pages, referrers and countries.

Properties and conversion goals have the same shape, each with one tool to list, one to create and one to delete. Funnels repeat those three and add a fourth, `savri_get_funnel_stats`, so funnels are the only one of these three groups with a get tool.